**`email_notification` and `email_notifications` in the Zoom Contact Center API**

These two inbox sub-paths differ by one letter and take different methods. The singular `email_notification` is used with PATCH to update an inbox email notification. The plural `email_notifications` is used with GET to retrieve the inbox's email notification list. Both sit under `/contact_center/inboxes/{inboxId}`, and the Zoom plugin in Anthropic's knowledge-work-plugins repository lists them with these operation IDs:

```
PATCH /contact_center/inboxes/{inboxId}/email_notification    Updateaninboxemailnotification
GET   /contact_center/inboxes/{inboxId}/email_notifications   Getinboxemailnotificationlist
```